**Q: After I saved our labor rate, Claude for Manufacturing confirmed it without stating the number. Does that mean the estimators won't see it on the cost sheet either?**

They will see it. Once a rate is written, the plugin's skills confirm it by name, as in *"labor rate is confirmed in the plant profile"*, rather than by value. Its `secret-config.md` also counts a reply as echoing the rate if it claims not to restate the number and then includes it anyway. Internal artifacts follow a separate rule: a rate on file, whether it comes from an environment variable or the plant's rates file, is multiplied out and shown there, because that is the point of a cost basis.